**`deleted` on a `user_actor` in Get Cost By Dimension**

`deleted` is a boolean on `user_actor` objects, which represent users in the Claude API's beta endpoint `GET /v1/organizations/analytics/cost`. It is true when the account has been deleted. It is equally true when the user is no longer a member of the organization or its associated organizations, for example after their membership was removed or they were deprovisioned via the identity provider. In either case `user_id` is still populated, so the cost can be reconciled.